**Organization limit** and **Workspace limits** are the two areas of the Claude Console spend limits page on Claude Platform on AWS. A limit needs at least one email recipient first. An address in **Email recipients** under **Organization limit** satisfies both kinds of limit, while a recipient under **Workspace limits** is sufficient for a workspace limit. After that, a user with the Admin role clicks **Set limit** or **Adjust limit** next to **Monthly spend limit** in the relevant area. For a workspace, they select it from the dropdown menu beforehand.